Jonas and his teammates have spent an hour debugging a slow search page with Claude in one long thread. Midway through, their admin announces that Datadog is now connected. Jonas asks Claude to "check the error rate," and Claude doesn't reach for Datadog, although a colleague's fresh thread in the same channel uses it.

The difference is the age of the thread. In Claude Tag, new threads pick up a newly added connector such as Datadog on their own. In an existing thread, the person has to ask Claude to use the service by name.

Jonas can stay in his thread and write:

```text
@Claude use Datadog to check the error rate for the search service
```

Starting a new thread also works. Either way, the Datadog connector must be on in that channel.